`IZoomVideoSDKDelegate`, the main event interface of the Zoom Video SDK, includes session callbacks and user callbacks. The Zoom plugin's Video SDK Linux guide shows `onSessionJoin()` and `onSessionLeave()` with no arguments, and `onError` with a `ZoomVideoSDKErrors` code and an integer detail code. The user callbacks, `onUserJoin` and `onUserLeave`, each receive an `IZoomVideoSDKUserHelper*` and a vector of users.

```cpp
virtual void onSessionJoin() override { /* Session joined */ }
virtual void onSessionLeave() override { /* Session left */ }
virtual void onError(ZoomVideoSDKErrors errorCode, int detailErrorCode) override { /* Error occurred */ }

virtual void onUserJoin(IZoomVideoSDKUserHelper*, IVideoSDKVector<IZoomVideoSDKUser*>*) override { /* Users joined */ }
virtual void onUserLeave(IZoomVideoSDKUserHelper*, IVideoSDKVector<IZoomVideoSDKUser*>*) override { /* Users left */ }
```